**Thinking: platforms and ZDR eligibility**

Thinking, the feature that lets Claude reason before answering, has stable status. It is stable on the Claude API, Amazon Bedrock, Amazon Bedrock (bedrock-runtime), Claude Platform on AWS, Claude Models on Google Cloud (Anthropic managed), Claude Models on Google Cloud (Google managed), and Microsoft Foundry. Thinking is eligible for zero data retention (ZDR), and restrictions apply to Covered Models.